Anthropic doesn't keep a record that it can't encrypt while a workspace's key management service is out of reach. Anything the Claude Platform workspace stored before the outage remains as it was, so the loss concerns only records from the outage that couldn't be encrypted. This rule applies to workspaces with a customer-managed key (CMEK), meaning an encryption key the organization holds in its own service and uses through Enterprise Data Controls or Enterprise Frontier Safeguards, which is in beta.